For a Claude Code Telegram bot to handle every message in a group, and not just @mentions and replies, two changes are required. One is made on Telegram: message @BotFather, send `/setprivacy`, pick the bot and choose **Disable**, since privacy mode otherwise keeps those messages from being delivered. The other is made in the group's entry in the Telegram plugin's `access.json`, where a value of `true` limits the bot to @mentions and replies. The field to switch to `false` is `requireMention`.

```jsonc
"requireMention": false
```